Suppose a helper function adds the general Managed Agents beta header to every request an application sends through the Anthropic SDK. Agent and session calls use that header anyway, but memory store calls return a 400. The SDK already sends `agent-memory-2026-07-22` on `client.beta.memory_stores.*`, and in the Claude Managed Agents beta a memory store request with both headers is rejected. The fix is to leave `managed-agents-2026-04-01` off memory store calls.